**I'm new to webhooks. How do I actually prove that an incoming request came from Zoom and not from someone else?**

Recompute the signature and compare it with the one Zoom sent. The partner-built Zoom plugin's webhook verification reference (anthropics/knowledge-work-plugins) does it in four steps:

1. Build the message `v0:${timestamp}:${body}`, taking the timestamp from the `x-zm-request-timestamp` header and using the request body.
2. Compute its HMAC-SHA256, keyed with your webhook secret token, as hex.
3. Prefix the hash with `v0=`.
4. Compare the result with the `x-zm-signature` header.

```javascript
const message = `v0:${timestamp}:${body}`;
const hash = crypto
  .createHmac('sha256', WEBHOOK_SECRET_TOKEN)
  .update(message)
  .digest('hex');

const expectedSignature = `v0=${hash}`;

return signature === expectedSignature;
```

Here `signature` is the `x-zm-signature` value. Mind the punctuation: the message begins with `v0:` and the expected signature begins with `v0=`.